# Test plan: which model and platform pairs to skip for compaction with preserved thinking

**Scope.** Our customer-support SDK wrapper uses Claude's compaction (an API-written summary that replaces older messages) and keeps recent turns together with their thinking blocks. Compaction and preserved thinking are in beta on the Messages API, and support depends on both model and platform. This plan says which Opus, Sonnet, Fable and Haiku pairs go into the test matrix.

**Platforms under test.** Claude API, Claude Models on Google Cloud (Google managed), Microsoft Foundry (hosted on Anthropic), Microsoft Foundry (hosted on Azure), Amazon Bedrock, Claude Platform on AWS.

| Model | Skip on |
| --- | --- |
| Claude Opus 5.5 | none |
| Claude Opus 5.6 | Amazon Bedrock, Microsoft Foundry (hosted on Azure) |
| Claude Sonnet 5.5 | none |
| Claude Sonnet 5.6 | Amazon Bedrock |
| Claude Fable 5.1 | Microsoft Foundry (hosted on Azure) |
| Claude Fable 5.2 | Amazon Bedrock, Microsoft Foundry (hosted on Azure) |
| Claude Haiku 5.5 | none |

**Smoke suite.** The rows with nothing to skip are Claude Opus 5.5, Claude Sonnet 5.5 and Claude Haiku 5.5. They are the only models listed on every platform, so the suite that runs on all six targets uses them.

**Notes for reviewers.** Neither Fable model belongs in the smoke suite, since both are absent from Azure-hosted Foundry. Claude Sonnet 5.6 has a single gap, and that gap is Amazon Bedrock; it does run in the Azure-hosted column.

**Assertion caveat.** Tests that set `thinking.block_binding.prefix_mismatch_behavior` to `"error"` on Claude Sonnet 5.5 or Claude Haiku 5.5 must use `thinking: {"type": "adaptive"}`, because `block_binding` works on those two models only with that setting.